`ANTHROPIC_API_KEY` stays in place at the start of a no-downtime switch from a static Claude API key to Workload Identity Federation. While the key keeps working, configure federation in parallel and confirm that the federation rule matches the workload's identity token. Deletion comes last. Once the workload is running on the federated token, delete the key on the Claude Console's API keys page, `platform.claude.com/keys/api-keys`.